Out of habit, network engineer Mei builds every load balancer with both IPv4 and IPv6. She did the same for the internal one in front of her company's Claude Code sign-in endpoint, and now developers are rejected when they run `/login`.

The endpoint is Claude apps gateway, and the cause is the address type. An internal dual-stack Application Load Balancer (ALB) publishes public-range AAAA records, which the `/login` private-network check rejects. Anthropic's worked AWS example for ECS Fargate, which is not a supported production deployment, creates the ALB as internal and IPv4-only:

```bash
ALB_ARN="$(aws elbv2 create-load-balancer --name claude-gateway \
  --scheme internal --type application --ip-address-type ipv4 \
  --subnets $PRIVATE_SUBNETS --security-groups "$ALB_SG" \
  --query 'LoadBalancers[0].LoadBalancerArn' --output text)"
```

Here `$PRIVATE_SUBNETS` holds the subnets the ALB attaches to and `$ALB_SG` is its security group. The flag that matters for Mei is `--ip-address-type ipv4`.